**How Claude Tag applies a change requested in a page comment**

Claude Tag edits a page it published when a comment sent to Claude asks for a change. The comment is sent with **Send to Claude** or by mentioning `@claude`, on a page published from a Slack channel or a thread in a channel. Claude makes the edit and publishes the update to the same link rather than a new one. Everyone who has the page open sees the updated version.